**Q: Is this a typo? Fable 5.2, Opus 5.6 and Sonnet 5 all show $0.20 for cache hits even though their input prices are nowhere near each other.**

The figures are correct. A prompt cache hit is priced as the model's base input price times a cache-read multiplier, and the multiplier differs across these Claude models. Claude Fable 5.2 and Claude Mythos 5.2 (limited availability) charge $8 per million tokens (MTok) for input and apply 0.025x. Claude Opus 5.6 and Claude Opus 5.5 charge $4 and apply 0.05x. Claude Sonnet 5 charges $2 and applies the standard 0.1x. Each calculation lands on $0.20/MTok. The match is limited to hits: cache writes and output tokens on these three groups are still priced differently.